**Whole-range totals and rounding to the hour**

A row that totals token usage over an entire date range, with no time split, uses boundaries rounded down to the hour. A `starting_at` of 10:20 is treated as 10:00, and an `ending_at` of 14:50 is treated as 14:00. This is how the legacy Claude Enterprise per-user token report in the Claude API, `GET /v1/organizations/analytics/user_usage_report`, behaves whenever the request does not include the optional `bucket_width` parameter, which would otherwise divide usage into `1d`, `1h` or `1m` buckets.